**Claude in Chrome consumption on Claude Enterprise**

Claude in Chrome has a side panel that runs as a Claude Cowork session on Claude Enterprise. As a result, a multi-step browsing task consumes tokens like any other agentic work in Cowork, which is a higher-intensity surface than standard chat. Admins manage it under Organization settings > Cowork.